**I keep hearing "August 31, 2026" in connection with thinking block errors on cloud platforms. What is that date?**

It's a cutoff for the 400 error that Claude Fable 5.1, Claude Opus 5.5, Claude Sonnet 5.5, and Claude Haiku 5.5 can return when a thinking block fails the prefix check (content before the block changed) and `prefix_mismatch_behavior` is unset. It matters on two platforms. On Amazon Bedrock, the error applies to AWS accounts that first used any Claude model there on or after August 31, 2026. On Claude Models on Google Cloud (Google managed), it applies to Google Cloud projects by the same rule. Accounts and projects whose first use came earlier can get either the 400 error or no error.